**The system message that must precede an assistant turn or end the list**

Placement is strict when an application revokes a tool between turns on the Claude API. The system message that does it has to be the final entry in `messages`, or sit directly ahead of an assistant message. In Python, revoking `get_weather` looks like this:

```python
messages.append({"role": "system", "content": [
    {"type": "tool_removal", "tool": {"type": "tool_reference", "name": "get_weather"}},
]})
```

The block is `tool_removal`, part of mid-conversation tool changes, a beta that needs its beta header and is not supported on Claude Sonnet 5.